# Design note: production handling of thinking mismatches after Claude API compaction

Compaction (beta) swaps older turns for an API-written summary block. Turns sent after the block are kept turns. On models with preserved thinking, their thinking blocks must pass a prefix check against the conversation that produced them, and they pass only under certain conditions, such as unchanged `system` and `tools`.

**Mismatch behavior.** Tests use `"error"` so that a failing block produces a 400. Production can set `thinking.block_binding.prefix_mismatch_behavior` to `"drop_block"`, and requests then go through even when a condition is broken. Send the `thinking-binding-controls-2026-08-01` beta header together with `compact-2026-09-04`.

**Signal to read.** Dropped blocks are reported in `input_transformations`, one entry each, carrying `reason: "prefix_binding_mismatch"`. Compare each entry's `path` with the positions of the kept turns. A path inside a kept turn indicates that a condition failed for that turn's thinking.

**Model constraint.** Claude Sonnet 5.5 and Claude Haiku 5.5 support `block_binding` only when thinking is `{"type": "adaptive"}`. A service running either model with a different thinking setting cannot rely on `"drop_block"`. It has to meet all the kept-thinking conditions or strip `thinking` and `redacted_thinking` blocks from kept turns.

**Field names across SDKs.** Services written in different languages spell the fields differently:

| API name | Java and PHP | C# and Go |
| --- | --- | --- |
| `prefix_mismatch_behavior` | `prefixMismatchBehavior` | `PrefixMismatchBehavior` |
| `input_transformations` | `inputTransformations` | `InputTransformations` |
| `block_binding` | `blockBinding` | `BlockBinding` |